**What ties my request on the AWS side to Anthropic's portal when setting up ZDR for end customers on Amazon Bedrock?**

An application token does. In the Bedrock console, click **Request access** on the **Zero Data Retention for Platforms** card, then **Generate token**, copy it, and paste it when the Anthropic Verification Portal asks. With the AWS CLI, the access request returns it as `applicationToken`, and you build this link:

```text
https://portal.anthropic.com/partner-login/aws#applicationToken=<application token>
```

Treat the link as a secret when you send it to the admin who can accept the zero data retention (ZDR) terms. It works for an hour. Include the AWS account ID, the organization to sign in to, and the instructions for linking the account and accepting the terms.